EDR Software, meaning the endpoint detection and response software an organization runs in the local Claude Cowork virtual machine, is a Third Party Feature under the organization's agreement with Anthropic. It is not part of Anthropic's Services. The organization chooses the security vendor and uses the software under its own agreement with that vendor. Running it in Cowork on Claude Desktop is available in beta for Team and Enterprise plans.